Claude acted as an always-available pair programmer for experienced developers at Palo Alto Networks, according to the company's case study. It assisted them with complex debugging and architectural decisions, and it gave instant feedback on code quality and performance optimization. The company ran Claude on Google Cloud and was then using Claude 3.5 Sonnet for IDE code chat and Claude 3.5 Haiku for code completion.